`/ip-legal:portfolio --audit`, in the ip-legal plugin of Anthropic's claude-for-legal repository, includes an expiration horizon check and an unwatched assets check. The first lists patents expiring in the next 24 months, even when no maintenance deadline applies, because the business may want to know for product planning, continuation strategy or a licensing window. The second finds registered marks missing from the watch list in CLAUDE.md → Brand protection and flags them as a gap, leaving the attorney to decide whether to add them.